Auto and Manual are the two values of the permission setting in the Claude message box, and they apply to the built-in browser in Claude Desktop, which runs the same safeguards as Claude in Chrome. In Manual, Claude asks before acting on a site for the first time, unless the user has already allowed it. In Auto, automated safety checks run before most actions. Some high-risk sites are blocked. In the legacy interface, where the message box shows **Chat** and **Cowork**, Manual is **Manually approve** and Auto is **Automatically approve**.